**I'm done in Organization settings. How do I get back to Claude itself?**

Check the bottom of the menu for "Back to app" and select it to return to Claude. This option belongs to the new Organization settings menu on Team and Enterprise plans, the version with the search box at the top of the page. Be aware that it may not be shown for you, so the instruction holds only when you can see it. If what you actually want is to change your own settings, take a different route: open your profile menu and select "Settings."